Changing a single string moved a sailing route planner from Claude Opus 5 to Claude Opus 5.6. Reviewing the Java diff, a teammate asks whether anything else shifted, given that the code never says how hard Claude should work.

One default did shift. Effort, the Claude API setting that controls thinking depth on the newer model, has a default that varies by model. Claude Opus 5 uses `high` when a request sets nothing. Claude Opus 5.5, Claude Opus 5.6 and Claude Sonnet 5.6 use `medium`. The planner therefore went from `high` to `medium` with the model swap.

To stay at high effort on any of those three models, the Java code names the level:

```java
MessageCreateParams params = MessageCreateParams.builder()
    .model("claude-opus-5-6")
    .maxTokens(16000L)
    .outputConfig(OutputConfig.builder()
        .effort(OutputConfig.Effort.HIGH)
        .build())
    .addUserMessage("Plan a three-day coastal passage.")
    .build();
```